# Exercise: Predict Which EKS Tokens a Federation Rule Accepts

In Workload Identity Federation (WIF) for the Claude API, a federation rule compares an incoming identity token with its `match` block and maps accepted tokens to an Anthropic service account. This rule serves an EKS pod:

```json
{
  "name": "prod-inference",
  "issuer_id": "fdis_...",
  "match": {
    "subject_prefix": "system:serviceaccount:inference:inference-worker",
    "audience": "https://api.anthropic.com"
  },
  "target": { "type": "service_account", "service_account_id": "svac_..." },
  "workspace_id": "wrkspc_...",
  "oauth_scope": "workspace:developer",
  "token_lifetime_seconds": 3600
}
```

Assume that every token below comes from the registered cluster and has `aud` set to `https://api.anthropic.com`.

**Problems**

1. The `sub` claim is `system:serviceaccount:inference:inference-worker`. Does the rule match?
2. The `sub` claim is `system:serviceaccount:inference:report-builder`. Does it match?
3. Someone edits the value to `system:serviceaccount:inference:*`. What changes for problem 2?
4. An exchange returns `401` `authentication_error` with the message `Authentication failed`. Where is the explanation?

**Solutions**

1. Yes. Both the Kubernetes subject and the Anthropic audience agree with the rule.
2. No. Without a trailing `*`, the value pins one `system:serviceaccount:<namespace>:<name>` identity. The equivalent for an IAM role is the full ARN, `arn:aws:iam::<account>:role/<role-name>`, also with no `*`.
3. The token now matches, since the final `*` creates a prefix match over the namespace. That edit is right only when every service account in `inference` should map to the same Anthropic service account.
4. Not in the response, which is opaque. Open the Claude Console's authentication history page at `platform.claude.com/keys/workload-identity?tab=history` to read the deny reason.